Organization-wide totals are not enough for Aiko, who runs staff training at a retail chain. She wants to see which people, which groups and which Claude products account for the things being created, so that she can plan her next sessions.

Artifact activity in the Claude API's beta organization Analytics API can be grouped. The type `BetaAnalyticsArtifactGroupBy` lists three dimensions, `"product"`, `"rbac_group_id"` and `"user_id"`, and they are set through `group_by[]`:

```
group_by[]=product
group_by[]=user_id
group_by[]=rbac_group_id
```

Without grouping, each row covers one (`artifact_type`, `is_shared`) bucket on a given day. With grouping, each row is further split by the flat group keys, and the counts are scoped to that cut. If Aiko groups by `user_id`, a count describes one user's activity in that bucket rather than the whole organization's.